Priya's audit script fires on every shell command Claude Code runs, though she only cares about git. Her workaround is a few lines at the top of the script that exit early for everything else.

A Claude Code hook's `matcher` filters tool events by tool name. For something narrower, each hook handler accepts an `if` field, written in permission rule syntax, which matches the tool name and its arguments together. `"Bash(git *)"` runs the handler when any subcommand of the Bash input matches `git *`. Likewise, `"Edit(*.ts)"` runs it only for TypeScript files.

```json
{
  "hooks": {
    "PreToolUse": [
      {
        "matcher": "Bash",
        "hooks": [
          {
            "type": "command",
            "if": "Bash(git *)",
            "command": "/path/to/git-audit.sh"
          }
        ]
      }
    ]
  }
}
```

The `if` field holds exactly one rule, so a second condition needs a handler of its own.